The BioRender connector reaches Claude Code by way of Claude. A user first connects BioRender in Claude and authenticates with a BioRender account. Next, the user signs in to Claude Code with the same Claude account, switching accounts with this command if a different one is active:

```
/login
```

The user then restarts Claude Code. Running `/mcp` afterward shows whether the connector appears in the claude.ai section of the list.